A site reliability engineer bookmarked a sample months ago that pairs an error tracker with a hosted agent. She opens the old folder in the cookbook repository to show a new teammate and finds only a short notice where the code used to be.

The sample is the Sentry × Claude Managed Agents example. Claude Managed Agents is Anthropic's hosted runtime for stateful, tool-using agents. The example used to sit in the anthropics/claude-cookbooks repository under `managed_agents/sentry`, and it has since moved to the Claude Quickstarts repository, where its path is `claude-quickstarts/managed-agents/sentry`. She should update her bookmark to this address:

```
https://github.com/anthropics/claude-quickstarts/tree/main/managed-agents/sentry
```

The two folder names differ by one character that is easy to miss when typing: the cookbook folder was `managed_agents`, with an underscore, while the quickstarts folder is `managed-agents`, with a hyphen.